**Four numbers to track per config version of a commerce agent**

For each config version of a shopping or merchant agent, four measures deserve a chart: what fraction of input is read from the prompt cache, the `elapsed_ms` timing, how many rounds each turn takes, and how many `tool_result` events are blocked, counted by the gate that blocked them. This recommendation comes from Anthropic's commerce-prompt-caching skill, one of the skills in the commerce-builder plugin from the anthropics/commerce-agents repository.